**The labels are readable, but the line order is wrong**

A manufacturing analyst asks Claude which of two product lines is higher in a given month. Every label on the chart is large, so he assumes magnification is irrelevant and keeps rewording his prompt.

Unreadable small text is only half of the failure mode; the other half is geometry. Claude sees an image in patches of 28×28 pixels. In the Claude Cookbook zoom-tool recipe's example, tuned for claude-fable-5, two lines sit about 26 units apart, roughly 8 pixels in the rendering. That gap is a fraction of one patch, and an ordering question at such a separation cannot be resolved at patch granularity.

What fits is a zoom tool, a function that Claude calls with pixel coordinates `x1`, `y1`, `x2`, `y2`. It crops that region from the full-resolution original and returns it magnified, so the two lines separate.